**Why a chat model cannot archive or author agents through the quickstart server**

A single mistaken tool call could brick a production agent if a chat model were able to archive it, because archiving has no undo. Writing and editing agents is a different concern: that work is meant for the `ant` CLI or the Console rather than a chat turn. For these two reasons, the Claude Managed Agents MCP server written in TypeScript, found at `managed-agents/mcp-server-typescript` in anthropics/claude-quickstarts, has no tools for `agents.archive`, `agents.create` or `agents.update`. It drives the agents that already exist in the workspace.